**Our MDM profile sets the fixed proxy key for Claude Desktop on 3P. On a test machine I added the PAC key to a local config file, expecting it to take over because the PAC key normally wins. It didn't. Bug?**

That behavior is expected. Once an MDM profile or registry policy sets either `egressProxyUrl` or `egressProxyPacUrl`, Claude Desktop on 3P ignores both keys in a local configuration file. Your local `egressProxyPacUrl` is therefore disregarded, and the profile's `egressProxyUrl` applies.

Some other keys in the profile, such as `disableAutoUpdates`, have the same effect, so local proxy keys can be ignored even when the profile contains neither proxy key. To test the PAC script, set it in the profile and relaunch the app. Both keys require Claude Desktop 1.44121.1 or later.